Authors and copyright holders take on no extra obligations because a licensee decides to follow a later version of the GNU General Public License. The licensee's position can change, since later versions may grant additional or different permissions, but that choice adds no duties for those who wrote or own the program. This protection is stated in section 14 of GPLv3, the license that anthropics/skills reproduces for FFmpeg 7.0.2.